Two actions, both performed by an organization admin, get a new non-personal identity ready for a shared Claude API workload: creating it, and adding it to the workspace. That identity is a service account, the thing a service account key acts as. A developer who needs one while moving off a legacy workspace key asks the admin, who creates it in the Claude Console on the page at `platform.claude.com/keys/service-accounts`, named Service accounts.